Amara's pipeline fires thousands of one-shot agent calls a day to label support tickets. She never goes back to any of those conversations, and she has a cron job that sweeps away the transcripts they leave on the build server.

The TypeScript Agent SDK can skip that writing in the first place. The `query()` option `persistSession` is a boolean that defaults to `true`. Set to `false`, it makes Claude Code skip writing a transcript to disk:

```typescript
import { query } from "@anthropic-ai/claude-agent-sdk";

for await (const message of query({
  prompt: "Label this ticket: my invoice shows the wrong address",
  options: { persistSession: false },
})) {
  console.log(message);
}
```

The trade-off is that the session can't be resumed later, which suits her throwaway calls but not a chat that users return to. The option also doesn't stop all disk writes. Some session files are still saved to disk even with `persistSession: false`.